Amara maintains a batch service that translates product listings with the TypeScript Agent SDK. To decide which failed jobs to requeue, she searches the output text for three-digit numbers with a regular expression, and it sometimes matches a price instead.

The number she wants has its own field. On the success arm of `SDKResultMessage`, the SDK's final result message, `api_error_status` holds the HTTP status code of the API error that terminated the conversation. It is absent or `null` when the turn ended without an API error, so her check has to cover both cases.

```typescript
function apiStatus(message: SDKResultMessage): number | null {
  if (message.subtype !== "success") return null;
  return message.api_error_status ?? null;
}
```

The field's place on the `subtype: "success"` arm fits how such failures are reported: a `success` result has `is_error: true` when the turn ended in an error such as a failed API request.